**Fixing an invalid request header value error**

The invalid request header value error in Claude Code, raised when a header value has a character HTTP can't carry, names the variable or setting at fault. Set that variable or setting again. Retype the characters around the position the message reports, and don't paste from the place the value came from before. To confirm which credential source is active, run this command in Claude Code:

```text
/status
```